On launch day, a climbing gym's route-setting assistant has saved nothing yet, and the log shows the very first exchange ending in "The path /memories does not exist." The developer's handler found no folder and reported a failure.

That reply is wrong for this case. With the memory tool enabled on the Claude API, `claude-opus-5-6` checks its memory directory before it starts a task, so an opening `view` of `/memories` can arrive while the store is empty. This is a normal request and should not produce an error.

`BetaLocalFilesystemMemoryTool`, the local-filesystem implementation in the Python and TypeScript SDKs, shows the pattern. It creates the memory root beforehand, then answers with the usual directory header and one line giving the size and path of the empty directory:

```text
Here're the files and directories up to 2 levels deep in {path}, excluding hidden items and node_modules:
{size}\t{path}
```

A custom handler can return the same two lines.